**Q: With Linked billing, I assumed the customer has to re-approve us for each session or each batch of requests. How often do we need to send them through the approval screen?**

Once is enough. In Linked billing, the Claude Platform OAuth (beta) feature that lets customers pay for Claude usage in your product through their own Claude organization, the customer gives your OAuth app a single approval. The result is called a connection: a tie between that customer's Claude organization and your app.

A connection stays in place until somebody ends it, and either party can do that, the customer or you. There's no need to design a per-session approval step, but your product should allow for a customer who was linked earlier and no longer is.